# How to Load the Zoom Video SDK from a Script Tag

The partner-built Zoom plugin in the anthropics/knowledge-work-plugins GitHub repository includes a session join example for the Zoom Video SDK for web. Its "CDN version" shows how to join a session from a plain HTML page, without importing the `@zoom/videosdk` NPM package.

**1. Load the SDK.** A comment in the example warns that some environments and ad blockers may block source.zoom.us, and it advises allowlisting the domain or using a permitted fallback strategy. The example's own tag points to `js/zoom-video-sdk.min.js`:

```html
<script src="js/zoom-video-sdk.min.js"></script>
```

**2. Get the SDK object.** A script-tag build is exported as `WebVideoSDK.default`. Assign that value to `ZoomVideo` first, then create the client from it.

**3. Initialize, join, and take the stream.** These calls follow the same sequence as the NPM version. The strings `'topic'`, `'JWT'` and `'User'` are placeholders for the session name, the server-generated Video SDK token and the display name.

```javascript
// CDN exports as WebVideoSDK.default
const ZoomVideo = WebVideoSDK.default;

const client = ZoomVideo.createClient();
let stream;

async function init() {
  await client.init('en-US', 'Global', { patchJsMedia: true });
  await client.join('topic', 'JWT', 'User');
  stream = client.getMediaStream();

  // Set up events and start media
  // ... (same as NPM version)
}

init();
```

**4. Keep the `await` on `join()`.** The example's rule on stream timing is to call `getMediaStream()` only after `join()` completes. Awaiting the join call is what places the stream assignment after that point.

**5. Add events and media.** The CDN version leaves this part as a comment, because registering event listeners and starting media work the same way as in the NPM version.